**Can I tell Claude Duet to stop asking before it posts to one Slack channel, and would it then handle payments without asking too?**

You can do the first. Claude Duet, Anthropic's proactive agent for work, accepts a standing rule, which is an ongoing instruction such as letting it post updates in a particular Slack channel without asking first. Payments are treated differently. Claude Duet is still designed to ask for your approval before higher-risk actions like payments and deletions, so expect a request for approval on those even when a rule covers your Slack updates.